A script that updates installation settings for many groups on one organization-owned plugin should issue those writes sequentially, not in parallel. The Claude Enterprise Plugins API handles simultaneous writes to a single plugin in series, and some of them may be turned away unapplied. A write rejected this way can be resent safely after a pause of a second or two. It is recognizable by its `503` status and the `x-should-retry: true` header.